**Choosing a `permission_policy` value tool by tool**

`permission_policy` is set on each tool in Claude Managed Agents (beta) and is how risky actions get approved. The name is `permissionPolicy` in Java and PHP and `PermissionPolicy` in C# and Go. Most tools should use `auto`. Switch a tool to `always_ask` if either of these holds:

- You cannot undo the changes it makes outside the sandbox.
- End-user text relayed to the agent should not be enough, by itself, to make it run.